Custom workflows, proactive insights and process improvements were the subjects of beta programs under way when Anthropic published its customer story on a work management company that uses Claude. The story presented the programs as an extension of that company's practice of treating customer relationships as strategic partnerships. The company running these AI betas was Asana.